# Self-test: storage and scope in Inference hooks

Try each question before reading its answer. All of them concern Inference hooks, through which a Claude Enterprise organization's AI security server allows or denies governed requests.

**1. An administrator wants to reread last week's prompts from the hooks system's own storage. Is that possible?**
No. That system doesn't keep prompt or response content. It stores the hook configuration and metadata on hook activity, for example verdicts, timestamps and request identifiers.

**2. Does switching hooks on change how the Claude product stores conversations?**
It does not. The product follows its own data retention rules either way, and so a message blocked on claude.ai remains in the conversation.

**3. A file check (beta, covering only some claude.ai uploads) refuses `notes.pdf`. What is left afterward?**
The upload isn't stored. The check drops the file and its file frame after the verdict, and the name `notes.pdf`, its labels and its content appear nowhere in the check's own records.

**4. Which setting makes file checks happen, and when do they fire?**
**Check files** must be on. The `file` event then fires for a covered file before that file is stored.

**5. A team wants to see what its server would deny without stopping anyone. What fits?**
Shadow mode fits, because it observes verdicts on live traffic and acts on none of them.

**6. The team then wants only part of the traffic inspected. What does it use?**
It sets a rollout percentage, which inspects a chosen fraction of requests.

**7. A member isn't set to Custom roles. Can an exclusion exempt them?**
No. Exclusions cover only members who are set to **Custom roles** and hold a chosen role.